# Worked example: two developers join a Claude for Government pilot of Claude Code

An administrator is piloting Claude Code, in early access in Claude for Government, on two Windows laptops. Managed settings, the JSON that directs Claude Code to the agency's gateway sign-in, are already deployed as machine-level Windows policy.

**Priya works in Windows Subsystem for Linux (WSL).** The administrator wants to maintain settings from Windows only, so she adds `"wslInheritsWindowsSettings": true` beside the other keys in the policy. Priya's Claude Code inside WSL now consults the Windows settings first, and no file has to be placed in her distribution. Priya has never used Claude Code here, so she runs `claude`, sees the gateway address on the **Cloud gateway** screen, and presses **Enter**. After the certificate check, her default browser opens the sign-in page and the terminal shows a one-time code. She authenticates with the agency's identity provider, confirms that both codes agree, and approves.

**Marcus uses the VS Code extension.** Signing in through the gateway in a terminal requires the standalone command-line tool, so he installs it. The copy of Claude Code that the extension runs obeys the same managed settings and must also be 2.1.336 or later. He reads the bundled copy's version from the extension's version number in the **Extensions** view.

Marcus signed in with claude.ai earlier, so he removes that first with VS Code's **Claude Code: Logout** command. Running this in a terminal would do the same:

```text
claude auth logout
```

Because he has used Claude Code on this laptop before, he starts the gateway sign-in with `/login` at the Claude Code prompt. Logging out again later would remove his gateway sign-in too.